A counterparty's file, an emailed document, or a template downloaded from elsewhere may contain instructions that its recipient never notices, tucked into a footer, header, comment, tracked change, or the text itself. Those instructions can steer Claude toward pulling out data, altering records, or carrying out destructive actions. For that reason only trusted documents should be used with the Claude for Word add-in. The name for this risk is prompt injection.